Proof that a local tunnel works from Claude all the way to the private server is a tool call with a result after it. In the MCP tunnels quickstart for Claude Platform, where tunnels are a research preview, the message that should trigger this in a Claude Console session is "Use the hello tool to greet tunnel." The sample MCP server has no authentication, which is why setup can skip past two labels on its card: **Connect** and **Needs vault**.